**When should an MCP authorization server fetch client metadata? I was planning to grab it the moment the request arrives.**

Wait until the user has been authenticated. SEP-991, the Model Context Protocol proposal created 2025-07-07, lists that as a best practice for authorization servers using OAuth Client ID Metadata Documents, the JSON files that clients host at the HTTPS URL serving as their client ID. Two further operational practices sit beside it. Put a rate limit on outbound metadata fetches, and log any fetch that fails so you can monitor those failures.